A sponsor's quality lead is hiring an outside firm to review a trial and needs to tell it which standard governs the work. Section 10.1.8, Quality Assurance and Quality Control, of the NIH/FDA clinical trial protocol template in Anthropic's clinical-trial-protocol skill states: "Regular monitoring and an independent audit, if conducted, must be performed according to ICH GCP." ICH GCP is International Conference on Harmonisation Good Clinical Practice. The sentence does not require an audit, and the example text in Section 10.1.7, Clinical Monitoring, lets the protocol say that independent audits will or will not be conducted. Once she chooses to have one, though, it must follow ICH GCP, as must the regular monitoring. The template refers readers to Section 10.1.7 for more on monitoring.